**Which beta headers go with Dreams?**

*I've worked with Managed Agents for a while and figured its header alone would cover this.*

Dreams use two beta headers: `managed-agents-2026-04-01` and `dreaming-2026-04-21`. The first one alone is not the full set.

Headers are only part of it. Dreams, the Claude Managed Agents feature in which Claude reads a memory store and past session transcripts to produce a reorganized store, are in research preview on the Claude API. You need to request access, and the form is at https://claude.com/form/claude-managed-agents. Submit that request first, then send both headers with your dream calls.